# Expected and listed: Zoom scopes that do not follow the endpoint name

Zoom granular OAuth scopes are permission strings built from a product, an action and a resource, so an endpoint's name often suggests its scope. The granular-scopes reference in the Zoom plugin's OAuth skill, part of Anthropic's knowledge-work-plugins repository, contains several entries where the name points one way and the listed scope another.

| Endpoint | What the name suggests | What the reference lists |
|---|---|---|
| List scheduled meetings (Revenue Accelerator) | A meetings resource | `zra:read:list_conversations` or `zra:read:list_conversations:admin` |
| Assign Team Managers (Revenue Accelerator) | The word "managers" | `zra:write:team_manages:admin` |
| Delete Workspace floor map | A delete action | `workspace:write:location` or `workspace:write:location:admin` |
| List released workspaces by timeout | The `workspace:` prefix | `zoom_rooms:read:list_release_infos:admin` |

Scheduled meetings share their scopes with the List conversations endpoint.

The "manages" spelling stands out against neighbouring membership scopes: `zra:delete:team_managers:admin` for Unassign Team Managers, `zra:write:team_members:admin` for Assign Team Members and `zra:delete:team_members:admin` for Unassign Team Members.

For floor maps, the write scope that covers adding or updating a map also covers deleting one. Fetching a location's floor map takes `workspace:read:location` or its `:admin` form.

The released-workspaces listing sits among the Workspaces endpoints but borrows a Zoom Rooms scope. The calendar endpoints in that group keep the usual prefix, though their resource is `workspace`: Get Workspace Calendar Free/Busy Event takes `workspace:read:workspace:admin`, and Set Workspace Calendar Free/Busy Event takes `workspace:write:workspace:admin`.